**Claude Tag error: "This organization has reached its limit of 5 registered gateways"**

The message "This organization has reached its limit of 5 registered gateways, which includes token endpoints" can appear when an admin connects an authorization server on Claude Tag's **Federated agent access** page. All 5 places are taken, whether by gateways or by the token endpoints of authorization servers. The fix is to remove an unused row from the **Gateways** table first and then connect the server. Connecting requires an organization Owner, or an admin with full Claude Tag management permission.